**How to keep costs down when retrying a refused request that used server tools**

These steps apply to Claude Platform applications that use fallback credit, the beta feature in which a refusal supplies a credit token that a retry on another model redeems. They matter most when the refused request had already run server tools and produced part of an answer.

1. **Put the beta on the first request.** Send `fallback-credit-2026-07-01` with each request that could end in a refusal. A refusal of a request that lacked the beta has no token to redeem.

2. **Move quickly.** You have 5 minutes before the token expires. Past that point, the fallback model charges the cache write price for the conversation.

3. **Continue the partial answer where possible.** Sending back the partial response lets the fallback model write only what remains of the answer. Server tools that had already finished aren't charged a second time.

4. **Budget for the partial response.** The text that you return is billed as normal input on the retry. The credit doesn't discount it.

5. **Expect no refund for the first attempt.** Server tools that ran before the refusal stay on the bill, and the credit doesn't pay back the refusal either. Whether a particular refusal is billed is governed by refusals and fallback pricing, separately from the credit.

Steps 3 and 5 describe different charges. Continuing prevents a repeat charge for completed server tools, while the original charge for running them remains.